`azure_ad_token_provider` is the parameter of the Python `AnthropicFoundry` client that enables Microsoft Entra ID authentication for Claude in Microsoft Foundry. It takes a token provider, built with `get_bearer_token_provider` from `azure.identity`. Substitute your resource name for `example-resource`, and use your custom deployment name as `model` if you chose one.

```python
from anthropic import AnthropicFoundry
from azure.identity import DefaultAzureCredential, get_bearer_token_provider

token_provider = get_bearer_token_provider(
    DefaultAzureCredential(), "https://ai.azure.com/.default"
)

client = AnthropicFoundry(
    resource="example-resource",
    azure_ad_token_provider=token_provider,
)

message = client.messages.create(
    model="claude-opus-5-6",
    max_tokens=1024,
    messages=[{"role": "user", "content": "Hello!"}],
)
print(message.content)
```